`zIndex` controls stacking in the Zoom Apps SDK Layers API, and the Zoom plugin's immersive-mode examples use three levels. The background image, drawn on a 1280x720 canvas, sits at `zIndex: 0` behind participants. Participant video sits at `zIndex: 1`. The webview overlay sits at `zIndex: 2`, on top of everything.

```javascript
await zoomSdk.drawImage({ imageData, x: 0, y: 0, zIndex: 0 });
await zoomSdk.drawParticipant({
  participantUUID: 'uuid-string',
  x: 0, y: 0, width: 640, height: 480, zIndex: 1
});
await zoomSdk.drawWebView({ x: 400, y: 600, width: 480, height: 100, zIndex: 2 });
```